For Claude Code to build on functionality that already exists in a project and see how the team writes code, Claude has to look at examples first. The developer supplies them by picking out the files related to the planned feature and asking Claude to read and analyze those files before any building starts. In the Claude Code workflow, this opening step is called feeding context into Claude.